A landscaper has just spent a conversation with Claude checking supplier bills against the jobs they belong to. At the end he says he wants this to be repeatable, and he has no wish to explain it all again.

The `build-agent` skill in Anthropic's Small Business plugin treats this as the best case. Its capture guide, `reference/capture.md`, says that when the task was walked through in the conversation, the transcript is the specification, and Claude should not start over with questions. Claude is told to extract four things from what already happened:

- The sequence: what happened, in order.
- The sources: every file, system, or place data came from.
- The decisions: every point where a judgment was made.
- The corrections: everywhere the owner said "no, actually".

Claude then confirms the shape with the landscaper in one pass.